**Q: How much faster did Palo Alto Networks ship features after adopting Claude?**

The reported gain is a 20-30% increase in feature development velocity. That figure comes from the Claude Platform customer case study on Palo Alto Networks, the cybersecurity company, and it refers to the company's use of Claude on Google Cloud to raise developer productivity. The number is given as a range, so it should be quoted as 20-30% and credited to the case study. It appears as one of the headline results, alongside a drop in new developer onboarding time from months to weeks.